Before running a multi-step routine, Mateus, who owns a food truck, wants to know whether one missing tool will stop the whole thing. In Anthropic's Small Business plugin these routines are commands, such as `/call-list` or `/plan-payroll`, and each chains several skills.

Commands inherit the connector requirements of the skills they chain, where a connector is a link from Claude to an outside tool. Whether a command can start is decided by the lead skill's requirement. The optional legs after that degrade per skill, so a missing optional connector reduces that step rather than blocking the command.

`/call-list` shows the pattern: HubSpot is its gate to start, while Mail (Gmail or Microsoft 365) only adds email context. Mateus should therefore check the gate first, then treat the other connectors as additions.